**Server-provided tools in an async tools session**

Async tools, a session setting in Claude Managed Agents (beta), let the agent keep working and replying while its tool calls run from short scripts that it writes. To do this, the agent uses two tools that the server supplies. One starts scripts and the other waits. Both tool definitions count toward the input tokens of each model request in the session, so the cost recurs with every request instead of appearing once at the start.